**Reply to a cautious teammate about `managed-agents-secure`**

Hi Priya,

You asked what would happen if I pointed Claude Code at our production agent on Claude Managed Agents (beta). The command belongs to the `claude-api` skill bundled with Claude Code:

```text
/claude-api managed-agents-secure
```

*"What does it look at?"* It first fetches the guide "Secure your Managed Agents deployment". Then it reads the agent itself, the agent's recent sessions and scheduled deployments, and the environments and vaults that those use.

*"Does it go through my files?"* By default it searches the files in the current folder for text resembling a secret key. Only the names of the files that match are listed. If you would rather skip the search, say so and it won't run.

*"Will it change our configuration?"* No, it modifies nothing, and that includes fixes. What we get is a report in three parts: every setting that should change together with a recommended value, the questions that only we can answer, and a statement of what it did not read. Applying the recommendations is our job.

*"What do I need on my laptop?"* Two things. The skill reads the agent through the `ant` CLI, so set that up for the workspace that the agent is in; the CLI quickstart shows how. You also need a current Claude Code, which `claude update` gives you. Have the agent's ID ready too. Type it after the subcommand, or leave it off and the skill will ask.